**Ran the AskUserQuestion HTML previews demo. How do I see what the agent is doing behind the UI?**

Watch the terminal where the server is running. The Node.js server in this Claude Agent SDK (TypeScript) demo logs each stream event that comes from `query()`, so you can follow the flow as it happens. Entries look like these:

```
[stream] system/init
block: tool_use (AskUserQuestion)
```

The second line tells you that Claude is calling `AskUserQuestion`, the tool it uses for clarifying questions. Since generating full HTML previews can take a moment, the log is a handy companion to the status line in the browser.